**Q: Our Owner just topped up the budget. How do I get Claude to review the PR it skipped yesterday, and can anyone on the thread ask?**

Request it with a comment once the budget is restored:

```
@claude review
```

That gets you the Code Review that was skipped for budget. Not everyone can ask, because the usual conditions for comment commands still apply. The commenter needs write access, meaning write, maintain, or admin permission on the repository. The command also belongs at the start of a new top-level comment on the pull request, not in an inline comment, a review body, or an edit. To confirm it worked, look for a **Claude Code Review** check run titled **Code review queued...** or **Code review in progress...**.